Someone who only needs to start chats, edit them and work in projects does not need an elevated role on a Claude Team or Enterprise plan. The User role already includes those abilities. Admins, Owners and the Primary Owner have them too, so all four built-in roles are equal when it comes to chats and project use.